Trimming the system prompt by a few sentences barely moved the input count for a ferry-schedule checker, and its author wants to know what else is in each request.

Much of it is the toolset definition overhead of the browser use tool. Declaring `browser_toolset_20260801` in a Messages API request adds the definitions of its member tools (such as `navigate`, `read_page` and `left_click`) and the tool use system prompt. With the default members, this comes to about 6,600 input tokens. Enabling all four optional members adds about 880 more.

The figure drops when members are disabled through `configs`, whose keys are member names. If the checker never needs to type, for instance, its entry can be:

```json
{
  "type": "browser_toolset_20260801",
  "configs": {"type": {"enabled": false}}
}
```

At least one member must stay enabled. The response's `usage` shows the exact count afterward.